Trying to be consistent, the developer of a language-learning quiz maker on Azure Kubernetes Service (AKS) entered the Claude API's app ID as the audience when telling Azure to trust the cluster. That field expects something else. In Workload Identity Federation (WIF) on AKS, a federated credential on the user-assigned managed identity trusts the cluster's OpenID Connect (OIDC) issuer for a single service account, named in `--subject` as `system:serviceaccount:<namespace>:<service-account>`. Its `--audience` is `api://AzureADTokenExchange`, the fixed value Microsoft Entra uses for incoming Kubernetes service account tokens. It has no connection to the app registration that represents the Claude API audience. Here `AKS_OIDC_ISSUER` holds the cluster's issuer URL:

```bash
az identity federated-credential create \
  --resource-group <RESOURCE_GROUP> \
  --identity-name claude-inference-identity \
  --name claude-inference-aks \
  --issuer "$AKS_OIDC_ISSUER" \
  --subject system:serviceaccount:inference:claude-inference \
  --audience api://AzureADTokenExchange
```